**Q: Bolt ran on the Claude Agent SDK from day one, didn't it?**

No. StackBlitz first built its own internal agent to power Bolt, its natural-language app builder. The team was planning a major overhaul of that agent when the Claude Agent SDK arrived. Founding Engineer Dominic Elm recalled the moment in Anthropic's case study: "We were looking at making a ton of improvements to our agent, looking at a v2. But then the Agent SDK came and it just made a lot of sense to go with something that is already used by so many people."

StackBlitz's AI team is small, and adopting the SDK moved its focus from building and maintaining agent infrastructure to product innovation.